**Which claude.ai plan do I need to reach a private MCP server through a tunnel?**

You need Claude Enterprise. MCP tunnels in claude.ai, which let an organization add a private Model Context Protocol (MCP) server as a custom connector for its members, are available on the Enterprise plan and on no other plan. An Enterprise organization also has to get access from its Anthropic account team, and some compliance configurations rule tunnels out.

This plan requirement describes tunnels used from claude.ai. If your goal is to use the private server from the Messages API or from Claude Managed Agents, that takes a separate MCP tunnel, which you set up on Claude Platform.